`cms_search_medcac` is a tool of the CMS Coverage MCP connector that searches MEDCAC meetings. MEDCAC stands for Medicare Evidence Development & Coverage Advisory Committee. The tool is one of the entries in the Healthcare MCP Tool Reference, which belongs to the Prior Authorization Review Skill in Anthropic's anthropics/healthcare GitHub repository.